Two routes lead to a credential for a workspace that Terraform has just created with the beta `anthropics/anthropic` provider, for use by the separate configuration that manages Managed Agents resources there. One is signing in under a new profile with `ant auth login --profile <new name> --workspace-id <id>`. The other is a federation rule, created for that workspace by the first configuration. The rule alone isn't enough: the first configuration also has to add the rule's service account to the workspace, using `anthropic_workspace_service_account`.